A product lead at a payments startup is sketching on a whiteboard what an automated reviewer must be able to do: check authorization, read the case, find precedent, look for linked accounts, save a verdict and ask a person for help. She wants a worked example to compare with her list.

The Claude Cookbook's fraud review agent, which runs on Claude Managed Agents with MongoDB Atlas, covers those jobs with six custom tools in a Python list named `TOOLS`. `verify_mandates` checks the signed AP2 (Agent Payments Protocol) mandates, and `get_transaction` fetches the record. `hybrid_search_similar_frauds` retrieves decided cases as precedent, while `detect_fraud_ring` traces an account's chain of transfers. `record_decision` saves the verdict, and `escalate` sends a risky case to a human. The first five have host-side handlers; `escalate` has none, because it is routed to the human resolver.